A member who leaves an organization loses their permission to run Smart Reports (aggregate usage analyses) on particular directory groups or on values of one directory attribute: Smart Reports, as a system actor, revokes that delegated scope. Organization admins can also set or revoke the scope directly. All of these changes share one type in the Claude API's `GET /v1/compliance/activities` results, `claude_insights_resource_access_updated`.